A summary of a vendor's email drops the invoice PDF, and that PDF is the only part that `ap-processor`, the bill-handling skill in Anthropic's Small Business plugin, actually needs. For that reason a handoff between skills is meant to carry the entire thread, with its attachment, sender's address, full history and timestamps intact. The instruction to Claude to pass threads whole rather than summarized is written into the inbox-manager skill.